**How many tools does the Datarails FinanceOS connector expose to Claude?**

Its listing on Claude's plugin marketplace shows 24 tools. Every name starts with one of four prefixes: `get_`, `list_`, `profile_` or `start_`. An example of each:

```
get_currency_rates
list_data_models
profile_numeric_fields
start_aggregation_by_id
```

The `get_` group is the largest, with twelve tools. Six names begin with `list_`, four with `start_` and two with `profile_`. The Datarails FinanceOS connector as a whole is read-only, and it never creates, modifies or deletes financial data in Datarails.